Claude agents at Beatriz's analytics firm write many files while they work, and her Kubernetes cluster offers both a slow disk type and a fast one. She wants to choose which kind backs each session's working directory.

With Claude Managed Agents self-hosted sandboxes, installed by the `cma-sandboxes` Helm chart, every session's sandbox gets a volume mounted at `/workspace`. The setting `sandbox.workspace.storageClassName` names the StorageClass of that volume. When it is left out of the settings file, the volume uses the cluster's default class. Beatriz can see which one that is:

```sh
kubectl get storageclass
```

The class marked `(default)` in the output is the one the sandboxes receive. If it is the slow disk, she puts the fast class's name in `sandbox.workspace.storageClassName`. The volume is `ReadWriteOnce` and 10 GiB by default, and its size is a separate setting, `sandbox.workspace.size`.